**Pull request description: defer the effort switch and new tool until after compaction**

**What changes.** Our Claude Sonnet 5 agent starts at low effort and later moves to default effort and gains a tool. Both changes break the prompt cache. This patch holds them until the first request after the first compaction, the step that summarizes the context once the prompt passes a token threshold.

**Evidence.** Anthropic tested these two changes on a Claude Sonnet 5 triage agent with the 5-minute cache in August 2026.

| When the changes were made | Cost per session |
| --- | --- |
| Requests 12 and 17 | $0.95 |
| Request that triggered the first compaction | $0.92 |
| First request after the first compaction | $0.75 |
| Never (default effort throughout) | $0.81 |

The $0.75 arm beat the no-change arm because of its earlier low-effort requests and second compactions in two no-change sessions, not because of caching.

**Please check the off-by-one.** Applying the changes on the triggering request loses most of the gain. In Anthropic's August 25 arm, the summarization pass then wrote the 81,000-token context to the cache instead of reading it, and that pass cost $0.21 where the later timing paid $0.04.

**Not covered.** Do not copy this timing to other models without testing. On November 9, 2026, Anthropic ran Claude Opus 5.5 and Claude Fable 5.2 on the Claude API with adaptive thinking and `prefix_mismatch_behavior` set to `"error"`. After a reply holding a compaction block followed by a thinking block, the next request succeeded unchanged. It got a 400 error when a tool was added or the system prompt was reworded. That test used one conversation of each kind per model.